A journalist covering developer tools is writing about how often programmers switch off the approval step in AI coding assistants altogether. She needs figures and a party to attribute them to.

Anthropic's August 7, 2026 article on Claude Code gives two. First, 62% of Claude Code users had either used `bypassPermissions` or clicked "don't ask again" on Bash, the tool for shell commands. Second, 25% of interactive sessions started in bypass permissions mode, so a quarter of them began with the permission step bypassed. Both numbers are Anthropic's own. The company presented them alongside its finding that users approved 97% of permission prompts, as part of its case for making auto mode the default, in which a classifier reviews each tool call instead of the user.